**Three first-time users, three outcomes**

Three people try Sign in with Claude (beta) on an app that requests the `email` scope, each with a `sub` identifier the app hasn't seen. The first has an address that no account uses, so the app presents its privacy policy and own terms, then creates an account. The second matches an account and continues into it without logging in. The third also matches but must log in to that account once, despite an existing browser login, and logging in to another account links nothing. The last two differ in `email_verified`: `true` for the second, absent for the third.